The access repository, at https://github.com/modelcontextprotocol/access, holds the member lists for Model Context Protocol (MCP) working groups and interest groups. It is more than a record of names, because the repository drives both GitHub team membership and Discord roles. Keeping a group's member list and access list current in it is a duty of that group's Leads or, in an interest group, its Facilitators.